**When editing the settings file changes nothing**

Marcus, a bioinformatics researcher, runs his Claude Code sessions under a `claude remote-control` server. He added `"agentPushNotifEnabled": true` to his settings file so that Claude could notify his phone, yet those sessions behave as before.

Sessions under a `claude remote-control` server follow the push notification value saved to his account, not the `agentPushNotifEnabled` key. To change the account value, Marcus runs `/config` in a Claude Code session in his terminal and turns **Push when Claude decides** on or off. That row is visible only with feature-flag fetching on.

The toggle may already show the value he wants. In that case he should change it and then change it back, which makes Claude Code save that value to his account. He still needs to complete the mobile push notification setup steps to receive anything.